**Choosing a replacement for the deprecated Dynatrace MCP Server**

The Dynatrace MCP Server is a plugin in the Claude marketplace on claude.com. Its listing describes it this way: "[DEPRECATED] Access Dynatrace observability data: logs, metrics, problems, vulnerabilities via DQL and Dynatrace Intelligence". A warning on the same page says that the package "is deprecated and no longer maintained." Anyone who relies on it, or who is about to install it, should therefore look at the two successors that the listing names. The choice between them depends on how the server is used.

**Is it used for local development?**
The listing's examples of this case are VS Code, Cursor, Claude Code and IntelliJ, and the list is left open-ended. The instruction for these users is to migrate to Dynatrace-for-AI + dtctl, found at https://github.com/Dynatrace/dynatrace-for-ai/.

**Is it used from one agent to another?**
Atlassian Rovo and GitHub Coding Agent are the examples given for agent-to-agent use, again in an open-ended list. Here the listing points to a different product, the Dynatrace Remote MCP Server, at https://www.dynatrace.com/hub/detail/dynatrace-mcp-server/.

| Situation | Named examples | Recommended move |
|---|---|---|
| Local development | VS Code, Cursor, Claude Code, IntelliJ | Dynatrace-for-AI + dtctl |
| Agent-to-agent | Atlassian Rovo, GitHub Coding Agent | Dynatrace Remote MCP Server |

The similar names can cause confusion. The Dynatrace MCP Server in the Claude marketplace is the deprecated package, while the Dynatrace Remote MCP Server is the one recommended for agent-to-agent work. A developer working in Claude Code falls under the first row and is directed to Dynatrace-for-AI + dtctl.